**What's a sound way to do a before-and-after comparison for the same people once they're on unified Claude?**

Combine three Claude Enterprise sources. First, pull spend by day for those members, before and after the move, from the Analytics API usage and cost data, which is in beta. Second, use the Analytics API activity data to see how much of their unified Claude activity (unified Claude joins chat and Claude Cowork) is chat and how much is sessions, meaning cloud sessions for agentic work plus the Cowork desktop app. Third, check the "How agentic is their work?" chart (beta) in Analytics for the wider view across products. The result sets the change in spend next to the change in how they work. Only the Primary Owner can turn on the API.